**Q: We've got one agent handing tasks to another by calling the Claude API from inside a `limited` Managed Agents sandbox. What replaces that?**

Multiagent orchestration in Claude Managed Agents (beta) can replace calls that pass work between agents, under two conditions. The agents must be able to run in the session's organization, meaning the organization that runs the session. They must also be able to safely share a single sandbox, including its files and its vault credentials.

When either condition fails, pick a different migration route. A narrow custom tool, run by your application with checked input, suits calls whose result the agent needs mid-session. You can also make the calls from your own machine, CI or servers.